**Throwaway runner for testing the Agent Proxy egress rule**

A throwaway runner is a temporary container or VM that shows what the egress rule blocks for self-hosted Claude Code runners that use the self-hosted Agent Proxy (public beta). The egress rule is the network rule that limits what runners can reach. Start the throwaway machine from the runner image, place it under the same rule as your real runners, and give it the same hosts entry for the proxy. When the throwaway is a VM, leave off the outbound rules of any firewall outside the VM, so the egress rule is the only thing blocking traffic.